**An in-memory dictionary as a document store**

A plain Python dictionary is enough storage to demonstrate reading and editing documents over the Model Context Protocol (MCP). IDs such as `plan.md` serve as keys, the text serves as values, and everything lives in memory:

```python
docs = {
    "plan.md": "The plan outlines the steps for the project's implementation.",
    "spec.txt": "These specifications define the technical requirements for the equipment"
}
```

One tool returns a value from the dictionary, and a second tool updates it. Claude Academy's "Introduction to Model Context Protocol" course uses this design for its document management server, `DocumentMCP`.